Suppose a person declines the `default` mode prompt for an edit inside the working directory, which is a prompt with no category, or dismisses a prompt that only a hook required. Claude Code v2.1.307 through v2.1.311 record that outcome in the OpenTelemetry `claude_code.safety_event` with `category` set to `"user_rejected"`. A denial of such a prompt by a `canUseTool` callback or a `--permission-prompt-tool` tool gets the same value. Check `decision_source` for the detail. On v2.1.312 and newer the event isn't sent, so look to `tool_decision` for refused calls.